A small business owner who wants prospect emails and follow-ups in their own voice, rather than copy that reads as AI-written, needs several things done: a voice learned from mail they already sent, a specific detail about each prospect to anchor the message, a sequence of later messages, an approval step before anything goes out, and a CRM record of every touch. Anthropic packages that workflow as outreach-composer, a skill in the Small Business plugin found in the GitHub repository anthropics/knowledge-work-plugins.